**Can I stop Claude from using specific Titan tools while leaving the rest on?**

Yes. Permissions for Titan MCP, the integration in the Titan Email plugin that links Claude to a Titan business email account, are set tool by tool in Claude's connector settings. Each tool can be set to Always allow, Needs approval, or Blocked. For example, a user could put `searchMsgs` on Always allow, keep `insertEvent` on Needs approval, and set `createRule` to Blocked. Needs approval suits event creation, since the Titan Email listing notes that creating events notifies other people and should be reviewed first.